# Troubleshooting: things that seem to be missing in unified Claude

These entries apply to the unified Claude experience, in which chat and Claude Cowork share one conversation. It runs on Pro, Max, and Ultra plans, and on Team and Enterprise plans where **Chat and Cowork unified** is turned on. If your message box still shows both **Chat** and **Cowork** options, your account doesn't have it yet.

## An old Cowork task doesn't come up in search

**Cause:** Search leaves out older Cowork tasks. Its coverage is your chats and your new conversations.

**What to do:** Open **Recents** at claude.ai/chats, where chats and Cowork tasks are listed together, and look for the task by its name. On accounts that have the new look, go to **Library** to find it. Earlier Cowork tasks open as they did before, so you can continue them. One exception applies on Enterprise plans: a task that ran on your computer opens read-only if your admin has turned **Cowork** off for your role or your organization.

## There is no way to branch from an earlier message

**Cause:** The unified experience doesn't offer branching a conversation from an earlier point.

**What to do:** If a running task is heading the wrong way, you can stop or redirect Claude while it works.

## Dispatch is gone

**Cause:** Dispatch in Claude Cowork has been retired, so you won't find it in the unified experience.

**What to do:** Read the support article "What happened to Dispatch in Claude Cowork" at support.claude.com/en/articles/13947068 to learn more about the retirement.